A teacher who codes on weekends built a homework helper that reads students' project folders and comments on them. He left the shell tool off his auto-approve list and assumed that this shut it off. Later he saw Claude request a shell command anyway.

In the Claude Agent SDK, leaving a tool out of `allowedTools` only means it isn't auto-approved, and the tool stays available. Blocking is the job of `disallowedTools` in TypeScript, or `disallowed_tools` in Python. Any tool listed there is blocked regardless of other settings, so an allow list or a permission mode doesn't let it through. His helper is written in TypeScript, so he sets this field on `Options`:

```typescript
disallowedTools: ["Bash"]
```

With `Bash` blocked, a denied call returns a rejection message to Claude instead of running the command.